The scoring rules for endgame explanations turned out to be wrong, and a chess site's engineer fixed them five rounds into improving a Claude-powered coaching feature. Her plan is to carry the round-five prompt forward as though nothing happened.

Eval hill-climbing, the cycle of editing a Claude app and re-running a fixed eval, does not keep earlier rounds automatically after a mid-run change to the rubric (the grader's criteria). Everything is re-graded first and the shift is measured: how many cases moved, and whether the ranking of variants changed. Then comes a decision, made with the person who owns the app, on whether the existing rounds still stand.

If the previous best variant is still best and its lead over baseline held, the loop continues. If the ranking flipped or the lead collapsed to noise, the move is to show the before/after table and propose restarting from baseline.